Automated security reviews in Claude Code were introduced by Anthropic on August 6, 2025. The launch consisted of two features. One is an integration with GitHub Actions, and the other is a new command typed inside Claude Code:

```
/security-review
```

With either feature, a developer can ask Claude to identify security concerns in code, and can then have Claude fix the concerns it found.